Checking an old Access Transparency event a second time relies on your own stored records. A run limited to recent Activity Feed events says nothing new about earlier ones, because an event outside the range being read is not compared with anything. The remedy is to run verification again on the event copies saved in the final step of past runs. This limit applies to the re-check step when you verify Anthropic's transparency log, a beta feature of the Compliance API.